**A zero-employee music tech company: a Code with Claude session**

Among the Code with Claude session pages on claude.com is one whose web address carries the title "I built an entire music tech company with Claude". Its description presents a music tech company that operates from Estonia and has zero employees.

According to that description, the company is shipping four things. The first is a gesture-to-MIDI app for macOS. MIDI is a standard protocol for sending musical instructions, such as notes and control changes, between instruments and computers, so a gesture-to-MIDI app turns gestures into those messages. The second is Eurorack modules, which are hardware units built for the Eurorack format of modular synthesisers. The third is a remote synthesiser platform, and the fourth is a collaborative music machine.

The description also lists where Claude was used. Three of the five areas are programming languages: C++, Swift and Elixir. The fourth is PCB design, meaning the design of printed circuit boards, the boards that hold and connect electronic components. The fifth is go-to-market work, the business activity of bringing a product to customers.

Read together, the two lists cover both software and hardware. The product line includes a Mac app alongside synthesiser modules, and Claude's reported role runs from writing in three languages to circuit board design and on to the commercial side of the company.